Hundreds of agencies hold public records in formats that do not match one another, and many of those records can be had only as bulk downloads. That is how the Claude marketplace listing for one service describes the state of official open data. The service answers with three steps, fetching, normalising and indexing, so that the records sit behind a single consistent interface. Its name is Twinkle Hub.